**Troubleshooting: a 400 error on a Messages API request that sets `temperature`, `top_p` or `top_k`**

*Symptom.* A request to the Claude Messages API fails with HTTP status 400, and the request includes at least one of `temperature`, `top_p` or `top_k`.

*Cause.* How these three parameters are treated depends on the API version and, on older versions, on the model.

| API version | Result of sending any of the three |
| --- | --- |
| `2026-10-21` and later | A 400 error on every model |
| Earlier than `2026-10-21` | Claude 4.7 and later models and Claude Mythos Preview can return a 400 error |

Staying on an older API version is therefore no dependable workaround. Claude Opus 5.6 falls under "Claude 4.7 and later", so it can reject the parameters there too.

*Fix.* Delete all three parameters, and put the behavior you wanted into the prompt. A basic request passes `model`, `max_tokens` and `messages`, as this Python SDK call shows:

```python
message = anthropic.Anthropic().messages.create(
    model="claude-opus-5-6",
    max_tokens=1024,
    messages=[{"role": "user", "content": "Hello, Claude"}],
)
```

*A different case to tell apart.* If you received a message whose `stop_reason` is `"refusal"`, look at its `stop_details` object, not at the request parameters. Refusal responses from all models include `stop_details`, and it tells you which policy category triggered the refusal.